**Q: Which Claude Code Base Action inputs let me authenticate without a static key?**

Five inputs configure workload identity federation, in which the workflow's GitHub OIDC token is exchanged for a short-lived access token. `anthropic_federation_rule_id` is the `fdrl_...` rule ID and requires the `id-token: write` permission. `anthropic_organization_id` is the Anthropic organization UUID. `anthropic_service_account_id` is the `svac_...` service account that the federated token acts as. `anthropic_workspace_id` takes a `wrkspc_...` workspace ID, and `anthropic_oidc_audience` sets the audience for the GitHub OIDC token request. Do not also set `anthropic_api_key` or `claude_code_oauth_token`, because a static credential takes precedence and federation will not be used.

```yaml
permissions:
  contents: read
  id-token: write

steps:
  - name: Run Claude Code with workload identity federation
    uses: anthropics/claude-code-base-action@beta
    with:
      prompt: "Your prompt here"
      anthropic_federation_rule_id: fdrl_xxxxxxxxxxxx
      anthropic_organization_id: 00000000-0000-0000-0000-000000000000
      anthropic_service_account_id: svac_xxxxxxxxxxxx
```